**Should I treat `pattern=unknown` as an Anthropic-side glitch? The kind is `blocks_removed`.**

No. In the Claude API's preserved-thinking diagnosis, which explains why the history before a replayed thinking block failed to match, `unknown` with kind `blocks_removed` or `blocks_replaced` still points at your harness. Either the history was shortened in a way the API has no more specific name for, or several edits landed at once.

Run `prefix_diff.py` on the two requests and read its attribution lines, such as `messages[i..j] removed` or `replaced by 1 message(s)`. Check sliding windows and summarizers, then apply the truncation or compaction fix. The choices include server-side compaction or context editing, and simple compaction, where you send a summary plus the new turn and nothing older.